**Why a Linux device still gets new Claude Desktop versions**

An administrator who blocks automatic updates across a mixed fleet may find that Linux machines keep receiving new Claude Desktop versions. The reason is the delivery path. Macs and Windows PCs fetch updates automatically from Anthropic's update server by default, while the standard Linux package gets its new versions from apt. Because apt handles those installs, the value of `disableAutoUpdates` makes no difference to them. Stopping updates of the standard Linux package requires turning off Anthropic's apt repository.